**Q: There's a colored dot at the bottom of my Claude Code prompt, and today it turned purple. What is it telling me?**

A: That dot is the PR review status indicator, which Claude Code 2.1.20 added to the prompt footer on January 27, 2026. It showed the state of the current branch's pull request as a colored dot with a clickable link, covering four states: approved, changes requested, pending and draft. Purple came two days later. Claude Code 2.1.23 (January 29, 2026) changed merged pull requests to show a purple status indicator in the footer, so a purple dot means that your branch's PR was merged.